**Removed or only deprecated? Settling an argument about the 4.6 models**

*My coworker insists `budget_tokens` is gone from Claude Opus 4.6 and Claude Sonnet 4.6. I say nothing changed there. Who's right?*

Neither of you, quite. On Opus 4.6 and Sonnet 4.6 the Claude API marks `budget_tokens` (a fixed token count for extended thinking) as deprecated, which is a step short of removal. Removal, with a 400 when the parameter is sent, applies to Opus 4.7 and later, Sonnet 5 and later, and Fable / Mythos 5/5.1/5.2. Your position fails too, because the mode to use on both 4.6 models is adaptive thinking:

```json
"thinking": {"type": "adaptive"}
```